Which Claude models can run thousands of test cases asynchronously at half the standard price? All of them can, because the Message Batches API, which implements batch processing, is available on every model. Individual batch extras can still vary by model. Extended output, the beta enabled by the `output-300k-2026-03-24` header, needs a model that has a batches output ceiling, and on Claude Opus 5.6 and Claude Sonnet 5.6 a request for more than 128,000 output tokens fails even when that header is sent.